**Q: The API rejected my retry that had a fallback credit token attached. It was a big prompt. Am I on the hook for it?**

No, that attempt costs you nothing. Under fallback credit, the Claude Platform beta (`fallback-credit-2026-07-01`) for rerunning a refused request on another model at cache read prices, a retry that the API rejects isn't billed, however large the prompt was.

Keep this outcome separate from a best-effort retry whose token fails. That kind of retry is served, is charged at the normal price, and never receives the credit afterward. If you plan another attempt with the token, remember that it expires 5 minutes after the refusal, and a later retry pays the cache write price.